**Tiny reasoning allowance on a model that predates adaptive thinking**

*I'd like just a little thinking, maybe 500 tokens, from an older Claude model over raw HTTP. How do I write that?*

Five hundred is under the floor. Claude models older than the adaptive-thinking group (Opus 4.6+, Sonnet 4.6+, Fable / Mythos 5/5.1/5.2) take extended thinking as `"type": "enabled"` plus a `budget_tokens` number, and that number has two limits: at least 1024, and strictly less than the request's `max_tokens`. The smallest valid budget looks like this in a Messages API body:

```json
"max_tokens": 16000,
"thinking": {"type": "enabled", "budget_tokens": 1024}
```

With a budget of 1024, `max_tokens` has to be above 1024. Models in the adaptive group use `{"type": "adaptive"}` instead.